An organization that wanted the enterprise feature added to Claude Code on December 12, 2025, was told to reach out to its Anthropic account team, which was the route given for turning it on. The feature in question was support for enterprise managed settings, and it shipped in Claude Code version 2.0.68.